# Worked example: a math teacher matches needs to Claude for Teachers

Consider a hypothetical middle school math teacher at a U.S. district that enrolled in Anthropic's Claude for Teachers shortly after August 28, 2026. She has four needs at the start of the year, and each one corresponds to something Anthropic described in that day's announcement.

**Need 1: find out what students are thinking about fractions.** The Check for understanding skill fits. It builds short checks aligned to standards, and their purpose is to surface student thinking so a teacher knows what to teach next. Her subject matters, because math is the subject for which the skill was available at launch.

**Need 2: plan next week's lesson and its handouts.** She turns to the existing lesson planning skill, into which Anthropic incorporated a lesson preparation step for back-to-school. The August 2026 improvements to existing skills also included accessibility upgrades to student-facing materials.

**Need 3: become more fluent with AI.** Claude for K-12 Academy, updated for the same back-to-school season, holds free AI fluency content that includes courses, guides, and classroom workflows. It is meant for K-12 teachers like her, and also for coaches and district teams, so her coach can draw on it too.

**Need 4: know how her data is treated.** Anthropic says that data from Claude for Teachers is not used for model training purposes. It also says that its K-12 Data Processing Agreement protects student information.